**Input/output pairs as Skill content**

The examples pattern means placing input/output pairs in an Agent Skill on Claude Platform: a sample input followed by the output the author wants for it. It is the same technique used in regular prompting. The pattern suits Skills whose output quality depends on seeing examples, such as one that writes commit messages. Its advantage is clarity, since examples communicate both the desired style and the level of detail to Claude better than descriptions alone do.